The `access_token` returned by the code exchange needs care in Claude Platform Linked billing, the beta feature that charges a product's Claude usage to a customer's own Claude organization. The code exchange is the step that follows the customer's approval of the OAuth app. When the customer approved only the deprecated `org:billing_attribution` scope, the exchange still returns an `access_token`, yet that value is not the customer's own access token. Don't use it as one; bill this customer as the app's operator service account.